`oct-HSM` is the `--kty` value for a hardware-protected AES key in Azure Key Vault. At 256 bits, it is the type that Anthropic strongly recommends for every new customer-managed encryption key (CMEK) for Claude, and it requires a Premium vault. Two RSA types are supported too, each at 3072 bits or larger. `RSA-HSM` is hardware-protected and needs Premium. `RSA` is software-protected and works in a Standard or Premium vault.